**My `respx` routes never match since upgrading the `anthropic` Python SDK to 1.x. Where does the fix go in a pytest project?**

It goes in an early pytest plugin. SDK 1.x uses `httpx2`, while `respx` and `pytest-httpx` patch `httpx`, so the alias from one name to the other must run before those tools and your test modules load.

```python
# tests/_alias_httpx.py
import httpx2

httpx2.alias_httpx()
```

```toml
# pyproject.toml
[tool.pytest.ini_options]
addopts = "-p tests._alias_httpx"
pythonpath = ["."]
```

If `addopts` already has a value, merge the `-p tests._alias_httpx` flag into it and keep the existing options. Projects that configure pytest in `pytest.ini`, `setup.cfg` or `tox.ini` use the equivalent settings there, and they work the same way.